Claude Opus 5.5 at `medium` effort scored 59.6% on DeepResearch Bench II, a rubric-graded research benchmark, at $1.68 USD per task in Anthropic's measurements. Claude Sonnet 5.5 at `high` effort scored 57.2% at $1.13 USD. Both figures cover the 44 tasks that every setting answered and the judge fully graded. The task-by-task difference was 2.4 points in favor of Opus 5.5, with a 95% interval of 1.0 to 3.8, and it came at about 1.5 times the cost.